Before a budget meeting, finance analyst Kofi wants to see the spending caps that are in force across his organization. The wiki table that someone once maintained by hand is out of date, and nobody trusts it.

The Anthropic Python SDK can list an organization's effective spend limits, which gives Kofi a programmatic read in place of the stale table.

```python
# client: an Anthropic Python SDK client
page = client.organization.spend_limits.effective.list(**params)
```

Behind that line is GET /v1/organizations/spend_limits/effective. The return type is `SyncPageCursor[SpendSummary]`, a cursor-based page whose items are `SpendSummary` objects. `list` is the only method on `spend_limits.effective`, and it takes no positional ID. Requests to raise a limit are a separate resource, reached through `client.organization.spend_limits.increase_requests`.